Noor supervises a small clinic that does transactional work for nonprofits, and she doubts that a standard menu of clinic types will describe it closely enough. The `/legal-clinic:build-guide` skill, from the legal-clinic plugin in Anthropic's claude-for-legal repository, asks which clinic the guide is for and lists seven choices: Immigration, Housing, Family, Transactional, Criminal defense, Consumer or Other.

If the answer is "Other," the skill asks for a short name. That name becomes the filename of the guide, the markdown file that configures the student-facing skills for the area, written in lowercase with hyphens. The skill gives two examples:

```
immigration-removal-defense.md
transactional-nonprofit.md
```

Noor answers "Other" and supplies a short name for transactional nonprofit work, which gives her a guide with the second filename.